Consent, Contract, Legitimate Interest and Legal Obligation are the four named options for stating an activity's lawful basis, with a fallback of "unclear — needs determination in PIA" that defers the question to the Privacy Impact Assessment. The line applies when GDPR is in the regulatory footprint and triage has concluded that a PIA or a mandatory data protection impact assessment (DPIA) is required. Anthropic's claude-for-legal repository asks Claude for it in the output of `/privacy-legal:use-case-triage`, a skill of the privacy-legal plugin.